Customers of a small tutoring app stare at an empty box while the agent composes an explanation. The founder, who codes the app herself, faked a typing effect by revealing finished text one letter at a time, which still starts late.

Live streaming in the Claude Agent SDK solves this properly. The SDK can yield `StreamEvent` messages, which contain raw API streaming events such as text deltas (small increments of text) and tool input chunks, delivered in real time. They appear only when partial messages are enabled, so an agent without that option never emits them. The option is `include_partial_messages` in the Python SDK and `includePartialMessages` in the TypeScript SDK.

Once she enables it, her message loop handles `StreamEvent` to show text as it arrives, and it still handles `ResultMessage` for the final text, token usage, cost and session ID.